**Finding the error code when an RBAC Group deletion fails**

A failed `DELETE /v1/organizations/rbac_groups/{rbac_group_id}` call, made by a Claude Enterprise organization against the Claude API, may be either a general HTTP error that any method can return or an error specific to Delete RBAC Group. A client handling failures should allow for both kinds. For the specific kind, the identifying code, such as `sandbox_egress_restricted`, sits in the response body at `error.details.error_code`.